An agent written with the TypeScript Agent SDK loads every filesystem settings source unless told otherwise, matching the Claude Code CLI defaults. To keep user, project and local settings out of a session, pass an empty array as `settingSources`. Doing so does not remove managed configuration: endpoint-managed policy still loads, and a session that authenticates with an organization credential on an eligible configuration still fetches server-managed settings.

```typescript
// Skips user, project and local settings; endpoint-managed policy still loads
const options = { settingSources: [] };
```